A professor who is spinning a company out of his lab assumes that good results will attract attention by themselves and that a working assay will find its users. A colleague asks him what happens if nobody notices.

The Optimization Function Selection skill in Anthropic's bio-research plugin, found in the anthropics/knowledge-work-plugins repository, starts from the opposite assumption. Under the heading "The Fundamental Truth," it names three default states: every new discovery defaults to irrelevance, every new technology to non-use, and every company to death. The professor's plan touches all three.

The skill says scientists must actively work against these defaults, and it names the way to do so: choose the right metrics and score well on at least one axis. For a technology such as his assay, the skill's two axes are how widely it will be used and how critical it is for the application.